**How to set up Claude Cowork to build exec slides from a variance workbook**

These steps prepare Claude Cowork to read your board-prep material and write a finished .pptx deck.

**1. Connect your tools.** A connector lets Cowork work directly with one of your systems, and you control its permissions and access. Open Customize → Connectors in Cowork and add the ones you need:

- Microsoft 365 reads the variance workbook and writes a real .pptx with editable charts and your master layout.
- Google Drive pulls last quarter's deck and the brand template from the shared FP&A (financial planning and analysis) folder.

**2. Gather the inputs in one folder.** Drag in the variance workbook, last quarter's deck and the list of known one-timers, meaning non-recurring items. For a March close, the folder could look like this:

```
FY26-Close / Board-prep / March
  variance-mar-2026.xlsx
  Q4-board-finance.pptx
  known-one-timers.md
```

**3. Point Cowork at that folder.** It becomes the working folder. Cowork reads its inputs from there and writes the .pptx back to the same place.

**4. Create a Cowork project from the board-prep folder.** The project keeps three things attached: the materiality threshold (the size above which a variance is worth reporting), the slide template and the CFO's preferred phrasing.

**5. Put recurring values in the project instructions.** Once materiality is stored there, a prompt that asks for movers "above our threshold" refers to your team's own number every month, without your restating it.